**On-call runbook: what should step one be for "is our EFS bucket still receiving data?"**

*I was going to write "check that `healthy` is `true` in the Admin API". It's a customer-owned Amazon S3 bucket.*

Make step one a look inside the bucket. While you send requests, watch for new objects under `slab/` or `safeguards-data/slab/`; that is how you notice a failure with Enterprise Frontier Safeguards (EFS, in beta) customer-owned storage.

The Admin API fields `healthy` (whether the latest check passed) and `last_checked_at` (when it ran) can supplement that, but don't rely on them alone. When Anthropic's daily check reaches no result, both fields keep their previous values. A bucket that has stopped working can therefore keep reporting `healthy` as `true`.